Monitoring LLM costs, exploring logs, tracking errors, creating and analyzing surveys, running and monitoring experiments, controlling feature flags, and building and managing insights and dashboards can all be done in conversation with Claude through a single connector, according to that connector's Claude marketplace listing. The listing that names these tasks is the one for PostHog.